**Q: Any way to know how big a prompt is, in tokens, without actually sending it to Claude for a reply?**

Use the Token Counting API. This Claude API endpoint counts the tokens in a message before the message is sent:

```
POST https://api.anthropic.com/v1/messages/count_tokens
```

Having the number in advance helps with two things: managing costs and managing rate limits. If your application assembles prompts from user-supplied text, for example, you can count first and then decide whether to pass the message on to the Messages API at `POST /v1/messages`, which is the endpoint that actually sends it to Claude.